An operations analyst has followed setup guides in which commands flew past and finished while he learned nothing. Before trying Anthropic's computer-use-best-practices demo in the claude-quickstarts repository, he asks whether its onboarding will explain itself.

The demo's `first-run` skill, a file of instructions for Claude, tells Claude to be conversational and to pause for confirmation between phases. It states the reason: "the goal is that they understand what each step does, not just that the commands succeed."

The walkthrough opens with a short orientation. Claude is told to say briefly what is about to happen: it will check the setup, run one safe browser-only task that does not touch the mouse or keyboard, and then open the trajectory viewer so the user can see what the model saw during the run.